"How do I get just the voice, with nothing playing behind it and no words on screen?" asks a freelance video editor who is making a talking-to-camera ad for a gym client.

The QuickDesign skill, part of the anthropics/claude-plugins-community repository, answers with two short lines added to the prompt for Seedance 2.0 reference-to-video (R2V):

```
No music score. No subtitles or on-screen text.
```

The lines are written as separate sentences, one for each scope. The first covers audio and suppresses the music bed that Seedance R2V automatically layers under the voiceover. The second covers the picture and suppresses the hallucinated captions that Seedance R2V burns into the pixels when a prompt contains quoted speech. The skill says not to expand these lines; the editor adds them as they are to the prompt that holds the spoken line.